**Qt and GTK Compared: Showing Remote Video with the Zoom Video SDK for Linux**

The partner-built Zoom plugin for Claude, in the GitHub repository anthropics/knowledge-work-plugins, includes an architecture guide for the Zoom Video SDK on Linux. The guide separates two kinds of component. Helpers control your own streams, so `videoHelper->startVideo()` starts your camera. Pipes receive other users' streams, so `user->GetVideoPipe()->subscribe()` receives their video.

In the guide's bot example, the subscriptions are made when users arrive:

```cpp
void onUserJoin(IZoomVideoSDKUserHelper*, IVideoSDKVector<IZoomVideoSDKUser*>* users) override {
    for (int i = 0; i < users->GetCount(); i++) {
        IZoomVideoSDKUser* user = users->GetItem(i);
        IZoomVideoSDKRawDataPipe* pipe = user->GetVideoPipe();
        pipe->subscribe(ZoomVideoSDKResolution_720P, videoDelegate);
    }
}
```

A delegate is an object whose callbacks the SDK invokes. In both toolkit patterns, the renderer implements `IZoomVideoSDKRawDataPipeDelegate` and receives frames in `onRawDataFrameReceived(YUVRawDataI420* data)`. The toolkits differ in how a frame reaches the main thread.

| | Qt | GTK |
|---|---|---|
| Example class | `QtVideoRenderer` | `GtkVideoRenderer` |
| Base classes | `QWidget` and the pipe delegate | the pipe delegate |
| Handoff | emit the `frameReceived(QImage)` signal | call `g_idle_add`, using the GLib main loop |
| What is handed over | a `QImage` converted from YUV | the `YUVRawDataI420*` frame |
| UI update | a slot attached with `connect` | the callback, which returns `G_SOURCE_REMOVE` |

For Qt, the guide describes emitting the signal as thread-safe, and the slot updates the UI on the main thread:

```cpp
connect(renderer, &QtVideoRenderer::frameReceived, 
        this, [this](QImage img) {
    videoLabel->setPixmap(QPixmap::fromImage(img));
});
```

For GTK, the frame pointer is marshalled to the main thread, where the GTK UI is updated safely.